**The EFS bucket instructions keep saying to press "Test setup" in the Console, but we use Claude via another company's product. Who presses it?**

That company does. For a customer-held bucket in Enterprise Frontier Safeguards (EFS), meaning an S3 bucket in your own AWS account, the company that offers you Claude both registers the bucket and runs "Test setup" in the Claude Console.

Your part comes in three steps. Before you apply the Terraform setup file, send the company your AWS account's ID, the bucket's name and the AWS region. Then apply the file with your `user_profile_id`, the `uprof_` ID that the company has for you. Afterwards, tell the company that the apply is done so that it can test. Wherever the file mentions the Console or refers you to Anthropic, go to that company instead.